# How to build, check and use the Anthropic SDK for C# from source

The Anthropic SDK for C# gives C# applications access to the Claude API, and its code is kept in the GitHub repository anthropics/anthropic-sdk-csharp. The repository's CONTRIBUTING.md gives the commands for working on the SDK locally. Most of them are scripts in the repository's `scripts` directory.

**Set up the repository.** Two scripts, run in this order, install the required dependencies and build the SDK:

```sh
$ ./scripts/bootstrap
$ ./scripts/build
```

**Format and lint the code.** Formatting arranges the layout of the code, and linting checks it for problems. Each job has its own script:

```sh
$ ./scripts/format
$ ./scripts/lint
```

**Run the tests.** A single script runs them:

```sh
$ ./scripts/test
```

**Use the local copy in another project.** A developer who wants a separate project to use the SDK from source adds it as a directory reference, which points at the library's folder on disk:

```sh
$ dotnet add reference /path/to/sdk/src/Anthropic
```

In that command, `/path/to/sdk` is a placeholder, to be replaced with the location of the local repository, while `src/Anthropic` is the library's directory inside it. The command differs from the ordinary installation in the repository's README, `dotnet add package Anthropic`, which adds the `Anthropic` package and does not refer to a local directory.